**Can we pay for Claude Team by bank transfer? Our finance department prefers ACH for software vendors.**

Not at this time. The Claude Team plan takes payment by card only, and three kinds of card work: credit, debit, and prepaid. ACH bank transfers aren't accepted, and neither is any other non-card method. Your finance team will need to pick a card for the subscription. If they would rather not put it on a company credit card, a debit card or a prepaid card is an equally valid choice for the Team plan.